A backend developer at an online shop keeps two folders of agent instructions on disk, one about Git habits and one about refunds. He wants the refund folder published under his company's billing hierarchy without moving it.

The MCP Skills Extension proposal, SEP-2640 (created 2026-04-23), sketches a server-side Python SDK wrapper for this. A skill is a directory containing a `SKILL.md`. A decorator takes the skill path, and the function returns the local directory:

```python
@server.skill("git-workflow")                 # → skill://git-workflow/SKILL.md
def git_workflow():
    return Path("./skills/git-workflow")

@server.skill("acme/billing/refunds")         # → skill://acme/billing/refunds/SKILL.md
def refunds():
    return Path("./skills/refunds")
```

The decorator's argument determines the URI. The folder `./skills/refunds` is therefore served as `skill://acme/billing/refunds/SKILL.md`, although its location on disk is flatter. This code is an illustrative example from non-normative guidelines for SDK maintainers, so it shows a suggested shape and not a required API.